While filling in a standard vendor questionnaire about Anthropic, a procurement analyst named Dana reaches a row that asks which agreements the vendor offers business buyers and which models they apply to. She has been guessing from forum posts and wants Anthropic's own pages instead.

Three articles in the "Privacy and legal" collection of the Claude Help Center (support.claude.com) match that row. "Business Associate Agreements (BAA) for Commercial Customers" covers the BAA, short for Business Associate Agreement, and is addressed to Anthropic's commercial customers. The subject of models has two separate articles, one titled "Covered Models" and another titled "Covered Models under a Business Associate Agreement (BAA)". Because the two titles are similar, Dana should check which one she has open: the longer title is the one that deals with models under a BAA.